A message that the browser couldn't be verified can appear when a user of Claude Desktop on third-party (3P) tries to sign in or approve on a claude.ai or Claude Console page and the firewall blocks a host required by the page's browser check. That check runs from `hcaptcha.com` and `*.hcaptcha.com`, with `captcha.claudeusercontent.com` needed in addition on claude.ai. Before a page loads, there can also be a Cloudflare check of the browser, which comes from `challenges.cloudflare.com`.